**Code with Claude and Extended Compared**

Code with Claude is a series of developer events hosted by Anthropic, and Extended is a second event that the company added to it. Anthropic's stated reason for the addition was capacity: "Demand for Code with Claude outpaced the room — so we extended."

| | Code with Claude | Extended |
|---|---|---|
| Audience | Software developers, engineers, and technical leaders building with AI | Independent developers and early-stage founders only |
| Program | Hands-on workshops, live demos of new capabilities, conversations with the teams behind Claude | Founder stories, builder deep-dives, laptops-open workshops from Anthropic's Applied AI team |
| Anthropic's description | "where you hear what's new" | "where you see it in the wild" |

The audiences differ in breadth. The main event addresses a wide technical group and offers sessions for a range of levels, from newcomers to Claude through experienced builders. Extended is narrower by design, since Anthropic describes it as just for independent developers and early-stage founders.

Workshops appear in both programs. At Code with Claude they are described as hands-on and share the day with demos and with conversations involving the teams behind Claude. At Extended they are laptops-open sessions from the Applied AI team, and they sit beside founder stories and builder deep-dives.

Anthropic's own one-line distinction follows the same split. It presents the first event as the place to hear about what is new, and the second as the place to see those things in use.